ISO 27001 appears among the five common frameworks in the compliance-tracking skill of Anthropic's Operations plugin, which is published on GitHub in anthropics/knowledge-work-plugins. According to the skill, the focus of ISO 27001 is information security, and it has three key requirements: risk assessment, security controls and continuous improvement. The phrase "ISO 27001" is also one of the skill's triggers.